Carlos is leaving a side project untouched for two months and worries that Claude Code's routine deletion of old files will erase what Claude has learned about the codebase.

Those notes are auto memory, Claude's notes to itself across sessions, stored in `~/.claude/projects/<project>/memory/`. They follow their own retention rule. The cleanup sweep, which deletes session data older than `cleanupPeriodDays` (30 days by default), leaves the memory files in place. Claude Code removes the directory only when it has stayed empty for the entire retention period. Carlos's transcripts will age out while he is away, but the notes remain.

He should confirm his version first. Before v2.1.228, the sweep handled folders inside the memory directory as session data, so old files beneath it could be deleted.